"How AI works" is a collection on Claude Academy, Anthropic's learning site at academy.claude.com, and its subject is how AI models work. The collection is organized into three parts. "Learning the basics" comes first, "Capabilities and limitations" follows, and "Going deeper" closes it. The collection's address is https://academy.claude.com/collections/how-ai-works.